Anthropic's description of the Code with Claude session on eval-driven agent development calls "Build better evals" the most repeated advice in AI engineering. Evals are evaluations that score what an AI system produces. The description says the hard part is following that advice when the output is a slide deck. Its stated goal is that attendees leave knowing how to turn "this looks bad" into a number they can move, with a working eval loop to prove it.